**`managed-agents/assistant-ui`**

`managed-agents/assistant-ui`, in the `anthropics/claude-quickstarts` repository, contains a spreadsheet analyst whose chat is built from assistant-ui primitives on top of Claude Managed Agents (beta). Three design choices define it:

- The managed sessions serve as the thread list.
- A single reducer turns the session event log into messages and tool cards.
- Each bash command renders an inline Allow/Deny gate before it runs.